A secondary school civics teacher is preparing a lesson on how public opinion is measured. She wants her class to look at polling on the president as charts rather than as a column of percentages, and she already works with Claude when she plans lessons.

The Claude marketplace on claude.com lists a plugin that fits this need: The Economist - Graphs, shown under the tagline "Polls, charts & insights". According to its listing, the plugin retrieves data from The Economist's Trump tracker and visualises it. Both halves matter to the teacher, since retrieval supplies the figures and visualisation supplies something she can put in front of students.

To get it, she opens the plugin's page at https://claude.com/marketplace/plugins/the-economist-graphs and selects "Add to Claude", a link that opens in a new tab.